A DevOps specialist deploys a containerized Claude Agent SDK worker, authenticated by API key, that picks up a task roughly every twenty minutes. She considered sending dummy requests between tasks just to keep the repeated context cached past its 5-minute default.

The `ENABLE_PROMPT_CACHING_1H` environment variable does this directly by requesting a 1-hour TTL (cache lifetime) on prompt cache writes. She can export it in the shell or container, or pass it through `options.env`:

```typescript
import { query } from "@anthropic-ai/claude-agent-sdk";

const options = { env: { ...process.env, ENABLE_PROMPT_CACHING_1H: "1" } };

for await (const message of query({ prompt: "Summarize this project", options })) {
  console.log(message);
}
```

The variable covers every request in both TTL buckets: the main conversation and everything outside it, such as subagents. Writes with a 1-hour TTL cost more than 5-minute writes, so she pays more per write in exchange for more cache reads.